# Briefing: The Elisa Founder's Code with Claude Session on Architectural Coherence

**Speaker.** Claude.com hosts a Code with Claude session page for a talk by the founder behind Elisa, a project that won a Claude Code hackathon.

**Subject.** The talk is about keeping Claude Code architecturally coherent at about 10,000 lines of code per day. That figure is approximate, and the session page writes it as "~10k lines/day". Architectural coherence here means that the parts of a codebase continue to fit a consistent structure while new code is added at that pace.

**Practices.** Two of the founder's practices are named in the session description:

1. A CLAUDE.md file is placed at every directory level. The description says these files serve "as a system prompt for the codebase". A system prompt is the standing set of instructions and context given to a model, so the comparison casts the CLAUDE.md files in that role for the project's code.
2. A staleness table is kept, with the stated purpose that "docs never rot". Rot, in this sense, is documentation falling out of date.

**Reported result.** According to the session description, the Elisa founder completed a full backend rewrite in one evening. The description gives a reason for the speed: the rewrite was possible in that time "because the boundaries were right". Both the one-evening duration and the credit given to the codebase's boundaries are the session page's account of the founder's work.